**Q: One of our older Security posture attestations shows no comment at all. Safe to assume there's nothing to lose if I redo it?**

Not if it was made before your organization's data-handling settings began blocking comments. An attestation records how your organization stands on a security control, and its comment is the written answer saved with it. On the Security posture page in claude.ai, a comment from before those settings applied is hidden but still stored, so an attestation that looks empty might have one.

Clearing the attestation deletes that hidden comment. Attesting again can delete it too, if the page doesn't refuse the save. Should you possibly need the text, contact your Anthropic account team before doing either.